After a key rotation, a customer-support chat vendor finds that its back end can no longer authenticate to `auth.claude.com`, even with JWTs signed by the old, untouched key. The only change was one new signing key added to the published key set without an identifier.

That omission explains the outage. In Claude Platform OAuth (beta), every signing key in the developer's JWKS, the published set of keys, must have a `kid`, or key ID. A single key lacking one makes the entire set unusable, so giving the new key a `kid` is the repair.

Two related rules apply to the client assertion, the JWT that the identity provider signs. The `kid` in its header must name a key in the JWKS. If that key declares an `alg`, the assertion must have been signed with that algorithm.